**I manage a field service crew with different roles in Motherboard. Am I right that each person's Claude only sees what that person can already see?**

You are right. Every request that Claude makes through the Motherboard connector runs under the account and role of the user who connected it. As a result, Claude's view of the company's Motherboard workspace is limited to whatever that user is allowed to see in Motherboard itself. If a technician's role does not allow access to a certain record, Claude will not see that record when working for that technician. The connector relies on your existing Motherboard permissions, and the access it gives Claude is read-only.